**Q: I run a newsletter on beehiiv. Is there some way to hook it up to Claude, and where would I even find that?**

Yes. The Claude marketplace on claude.com lists a beehiiv connector, an integration that links your beehiiv workspace to Claude. Its listing describes the purpose in one line: "Connect your beehiiv workspace to draft, design, analyze, and more." You install it from the listing page at https://claude.com/marketplace/plugins/beehiiv-connector by selecting the "Add to Claude" button, which opens in a new tab. Once connected, Claude works with the workspace through the connector's named tools, such as `edit_post` and `get_ad_report`.